An owner searching the claude.ai audit log export for member sign-outs needs just one event name, since a finished beta Admin API sign-out and the **Sign out everywhere** action on the Members page are recorded as the same event. Where the Claude Enterprise organization has the Compliance API, the Activity Feed carries the event as well and adds how many trusted devices and sessions the request ended. The name to look for is `org_user_trusted_devices_revoked`.